A new protocol writer is confused by a case in which someone stops taking the study drug but still comes to every appointment. Has that person left the trial? The clinical-trial-protocol skill in Anthropic's anthropics/healthcare repository says no, and it structures the protocol around the difference.

The skill tells Claude to generate protocol Section 7, Study Intervention Discontinuation and Participant Discontinuation/Withdrawal, at a target of 80 lines and in three subsections. Subsection 7.1, Discontinuation of Study Intervention, covers a participant who stops receiving the intervention but continues in study follow-up. Subsection 7.2 covers withdrawal from the study, where the participant withdraws completely and has no further participation. Subsection 7.3 deals with participants lost to follow-up.

The person in the writer's example falls under 7.1. Each of 7.1 and 7.2 has its own criteria and procedures, so the label determines what happens next.